A bike-share app moderates rider notes left at docking stations. Its Claude API prompt lists a dozen defined rules and ends with "Is this okay?", so the backend has no fixed reply format to parse. Anthropic's Python example `moderate_message_with_definitions` closes its prompt with instructions that cover both the rules and the format. After the message and the category definitions, it says:

```text
It's important that you remember all unsafe categories and their definitions.

Respond with ONLY a JSON object, using the format below:
{
  "violation": <Boolean field denoting whether the message should be moderated>,
  "categories": [Comma-separated list of violated categories],
  "explanation": [Optional. Only include if there is a violation.]
}
Do not include markdown formatting or code fences in your response.
```

`violation` is the Boolean verdict, `categories` lists the rules broken, and `explanation` is optional, wanted only for violations. The final line asks for bare JSON without markdown or fences. In the example's Python f-string, the outer braces are written `{{` and `}}`.